A freelance developer has been asked to look after the marketing setup of a small gym chain. Before the owner's spring campaign, she wants to know which failures Claude has instructions for when it makes graphics in Canva.

The canva-creator skill, part of Anthropic's small-business plugin in the GitHub repository anthropics/knowledge-work-plugins, answers this in its Canva Connect API reference. That reference lists five error codes to handle, each paired with a response:

- `PERMISSION_DENIED`: a scope is missing or the account tier is wrong.
- `DESIGN_NOT_FOUND`: the design ID is wrong.
- `AUTOFILL_FIELD_NOT_FOUND`: a template field name does not match.
- `RATE_LIMIT_EXCEEDED`: too many requests were sent.
- `JOB_FAILED`: an asynchronous job failed.

The responses differ by code. Some call for looking data up again, one calls for reconnecting Canva, and only `RATE_LIMIT_EXCEEDED` comes with an instruction to wait 60 seconds and retry.